# Worked example: what a coding agent would cost without prompt caching

Prompt caching on the Claude API bills the repeated part of a prompt as a cache read instead of as ordinary input. To size the benefit, Anthropic took the recorded token counts from Claude Opus 5.5 and Claude Sonnet 5.5 runs on 478 SWE-bench Pro coding problems and priced them twice.

The caching factor is a ratio. Its numerator is the token cost with every input token charged at the input price and output tokens unchanged. Its denominator is the cost as a customer's organization is metered, with a task's first request priced as a cache write.

| Model | Effort | Factor |
| --- | --- | --- |
| Claude Opus 5.5 | `low` | 2.4 |
| Claude Opus 5.5 | `medium` | 3.3 |
| Claude Opus 5.5 | `high` | 3.8 |
| Claude Opus 5.5 | `xhigh` (one run) | 5.4 |
| Claude Sonnet 5.5 | `medium` | 2.4 |
| Claude Sonnet 5.5 | `high` | 3.1 |

Suppose an agent with a similar token profile spends $100 USD with caching on Claude Opus 5.5 at `medium`. Uncached, the same tokens would cost about $330 USD. A cached bill of $100 USD at `xhigh` would correspond to about $540 USD, and one at `low` to about $240 USD. On both models the factor climbed as effort rose.

The Sonnet 5.5 rows assume cache reads at $0.10 USD per million tokens. At that model's launch price of $0.20 USD, the factor at `high` is 2.8 instead of 3.1. A $100 USD cached bill at `high` maps to $310 USD uncached under the $0.10 USD price.

Cache reads are also the only price that separates Claude Sonnet 5.5 from Claude Sonnet 5. Everything else is charged equally, and Sonnet 5.5's cache reads cost half as much.